**What does `schema_enforcement_failed` mean in a Claude Messages API response?**

*I assumed structured outputs could never produce anything off-schema. Why is there a stop reason with "failed" in its name?*

Mismatches are rare, but they can happen. A Messages API response that uses structured outputs or strict tool use might not match the schema you supplied. On models later than Claude 5.5, the API can tell you when this happens by setting `stop_reason`, the response field that explains why generation ended, to `schema_enforcement_failed`.

Because it is a `stop_reason` value, it arrives in the body of a successful response and not as an HTTP error. When you see it, throw the response away and leave its tool calls unexecuted.